**Finding the issuer to register for an EKS cluster**

Registering a federation issuer for EKS pods that use projected service-account tokens with the Claude API (Workload Identity Federation) requires a URL that differs for every cluster. Query the `cluster.identity.oidc.issuer` field to get it:

```bash
aws eks describe-cluster --name <cluster-name> \
  --query "cluster.identity.oidc.issuer" --output text
```

The command prints a value resembling `https://oidc.eks.us-west-2.amazonaws.com/id/6FA42E7BFDE8549CB...`. That output is the cluster's OIDC issuer URL, the value to register with Anthropic.